**Aesthetic guidelines in the Canopy build plan**

The aesthetic guidelines of the Canopy build plan, in Anthropic's archived riv2025-long-horizon-coding-agent-demo repository, combine several ingredients for the JIRA-like app Canopy. The colors form a forest canopy palette of deep greens, warm earth tones and amber accents. The layout takes JIRA-inspired information density and adds better whitespace. The details are subtle organic touches: rounded corners, soft shadows and natural color transitions. The plan's stated aim is a distinctive, professional look that avoids typical AI-generated purple gradients, excessive rounded corners everywhere and a generic "modern" aesthetic.